A solo in-house lawyer is reviewing an offer in an unfamiliar state, and the database search comes back nearly empty. She worries that an assistant will quietly paper over the gap.

The hiring-review skill in the employment-legal plugin of Anthropic's claude-for-legal repository has a rule called "No silent supplement." When the configured legal research tool returns few or no results, the skill tells Claude to report what was found and stop. It must not fill the gap from web search or model knowledge without asking.

Claude is to state the result count and tool, say coverage appears thin, and offer four options: broaden the search query; try a different research tool; search the web, with results tagged `[web search — verify]` to be checked against a primary source before relying; or flag as unverified and stop. A lawyer decides whether to accept lower-confidence sources.